The 401 text `API key has expired.` concerns only one of the two key types on the Claude Compliance API. It reports that a Console Admin API key (`sk-ant-admin01-...`) has passed its expiration date, and it arrives with the type `authentication_error`. Compliance Access Keys (`sk-ant-api01-...`) are not created with an expiration date, so the message is not about them. The fix is to create a new key and switch the integration to it.